`web_tools.max_content_tokens`, like `web_tools.allowed_domains` and `web_tools.blocked_domains`, does two things when it is added to the settings of a self-hosted Claude Managed Agents server and the change is applied. It sets its limit for every agent on the server, and it turns on the `web_search` and `web_fetch` tools. The second effect means that session text can then reach the inference provider's search service through queries and fetched sites through URLs.